A `bundle_domain` object comes back when you create a domain entry (a host allow or block rule) with the beta Claude Tag API, which only Claude Enterprise organizations can use. It holds an `apr_` ID, `bundle_id`, `match`, `action`, `read_only`, and two timestamps, with defaults filled in. An allow entry sent with hosts alone returns:

```json
{
  "type": "bundle_domain",
  "id": "apr_01Tk7mWb4XcQ9dF2yLs8Vn3e",
  "bundle_id": "capp_011CZkZjLP1cWxj5EtMmdgbq",
  "match": {
    "hosts": ["status.example.com"],
    "ports": [443],
    "methods": ["GET", "HEAD", "OPTIONS"],
    "path_patterns": null,
    "condition": null
  },
  "action": { "type": "allow" },
  "read_only": false,
  "created_at": "2026-12-16T10:12:45Z",
  "updated_at": "2026-12-16T10:12:45Z"
}
```